A question that Claude sends to CAISey, CAIS's assistant, has to sound like one the advisor would ask. The reason given in the Claude for Financial Advisors plugin is that the question lands among the signed-in advisor's own CAISey threads, with no mark showing that Claude sent it. The plugin's `ask-caisey.md` states that this holds for every call to the `ask_caisey` tool, whether the call starts a thread or continues one.